Per-agent web search and web fetch restrictions work on a self-hosted Claude Managed Agents server as they do on the hosted service: they determine what each agent can read. They come into play once the operator has enabled the web tools, `web_search` and `web_fetch`, which a self-hosted server leaves off by default. Limits meant for every agent on the server are set separately, in the web tool settings.